**Q: I rewrote half of a skill's instructions and honestly can't tell whether the new draft beats the old one. I assumed Claude Code evals only compare skill-on with skill-off. Is there anything for old versus new?**

There is. Besides with-skill and without-skill benchmarks, the skill-creator plugin for Claude Code offers version comparison: it runs a blind A/B between two versions of the same skill. The purpose is to let you confirm that an edit really is an improvement before you commit it. If you don't have the plugin yet, enter `/plugin install skill-creator@claude-plugins-official` at the Claude Code prompt in a terminal, or install it from the official marketplace in the VS Code extension or desktop app.